**Two tool calls in one turn, one timed out. How many results go back?**

Two. With Claude API tool use, the `user` message that answers a response needs one `tool_result` block for every `tool_use` block (tool call) in the assistant's content, and a failed tool is no exception. Report the failure in its own block with `is_error` set to `true`, and point each block at its call through `tool_use_id`:

```json
{
  "role": "user",
  "content": [
    { "type": "tool_result", "tool_use_id": "toolu_01", "content": "15 degrees" },
    {
      "type": "tool_result",
      "tool_use_id": "toolu_02",
      "content": "Timed out while fetching the forecast",
      "is_error": true
    }
  ]
}
```

Count the `tool_use` blocks in the response, and make sure your reply has the same number of results.